Traffic to two different Claude model versions may count against the same limits, because model rate limits are grouped and a group can hold several versions. An organization's response might, for example, list `claude-opus-4-6` and `claude-opus-4-8` in one entry. To see where a given model ID or alias belongs, list the limits with the Admin API's Rate Limits API, skip non-model groups where the value is `null`, and search the `models` field of each `model_group` entry.